Header-only injection is the setup in which a Claude Managed Agents (beta) `environment_variable` vault credential has `header` turned on and `body` turned off in its `injection_location` object. Substitution of the real secret is then confined to request header values. This fits most services, since they take an API key from a header. It also leaves out the request body, which is the wider exposure surface because payloads are frequently built from content the agent is handling. At creation, this setting is enough:

```json
{"injection_location": {"header": true}}
```